To remove a webhook endpoint that belongs to an organization, a developer using the Claude API sends a `DELETE` request to `/v1/organizations/webhooks/{webhook_endpoint_id}`, putting the endpoint's ID in the last path segment. This operation is named Delete Organization Webhook Endpoint. It is in beta, so the request carries `anthropic-beta: webhooks-2026-10-07`. A `404` comes back if that header is absent or if Anthropic has not yet switched the feature on for the organization, and the feature is unavailable where HIPAA readiness is enabled.